**Growing Claude Code adoption in a custom development environment**

Adoption of Claude Code across an organization depends in part on how simple deployment is. When the organization has a custom development environment, the install step deserves particular attention from whoever runs the rollout. The recommended move, considered key to getting more people using the tool, is to build a "one click" way to install Claude Code.